A data analyst wants an AI assistant to query a very large table of records and fears the request will stall or cut off partway through. Anthropic's October 31, 2025 article "What is Model Context Protocol?" says the Model Context Protocol (MCP), the open standard that connects LLMs to external systems such as databases, has features for this. Response streaming prevents timeouts on large data operations. The protocol also supports pagination, filtering and partial responses to handle large datasets efficiently. For the analyst, that means data reached through an MCP server, the component that makes an application's tools and data available to AI, can be returned in pages, narrowed by filters or delivered in part, with streaming guarding against timeouts on big operations.